**Our schemas already live as plain JSON Schema. Can Claude's TypeScript tool runner take them as they are, and is there a catch?**

It can. Anthropic's TypeScript SDK has `betaTool()`, which defines a tool for the beta tool runner (the helper that executes tools when Claude calls them) from a JSON Schema object, with no Zod involved.

The catch is that the input Claude generates isn't validated at runtime. Any check you depend on belongs inside `run`:

```typescript
import { betaTool } from "@anthropic-ai/sdk/helpers/beta/json-schema";

const doubleTool = betaTool({
  name: "double_number",
  description: "Double a number",
  inputSchema: {
    type: "object",
    properties: { n: { type: "number", description: "Number to double" } },
    required: ["n"]
  },
  run: async (input) => {
    if (typeof input.n !== "number") return "n must be a number";
    return String(input.n * 2);
  }
});
```